Planning a festival poster, Yuki wonders what she will actually receive if she asks Claude for art made from code. Will it be a picture, a program, or a written idea?

Under the algorithmic-art skill in the anthropics/skills repository, the output format lists two things. The first is an Algorithmic Philosophy, delivered as markdown or text, which explains the generative aesthetic behind the piece. The second is a single HTML artifact: one self-contained file of interactive generative art.

The skill also fixes where that artifact begins. Claude is told to build it from `templates/viewer.html`, a template bundled with the skill, and to start from that file rather than from scratch. So Yuki should expect a written statement of the aesthetic, plus one HTML file that draws the work and lets her interact with it.